A university's IT director runs two AI agents today and expects many more in the coming years. He wonders how much security to build now, and whether there is a point at which the work can be declared done.

Anthropic's guide "Zero Trust for AI Agents" offers a three-tier framework that is meant to accommodate different organizational needs. Organizations begin at the tier called Foundation, then progress systematically as their deployments scale and their risk increases. For the director, that means starting at Foundation and moving up as the number of agents and the risk they carry grow.

On his second question, the guide says that the tiers "provide a roadmap, not a finish line." Its reason is that threats evolve and controls must advance with them, so reaching a tier does not mark the end of the work.